**Worked example: routing four proposals through the MCP File Uploads Working Group**

Suppose four contributors bring ideas to the Model Context Protocol (MCP) File Uploads Working Group, which is designing file input descriptors, the declarations that mark an input as a file. Each idea takes a different route.

**Proposal 1: settle a design detail of the descriptor.** Technical design within scope is decided by working group consensus. Because descriptors count as input-parameter metadata, the outcome should also remain consistent with the broader annotation taxonomy of the Tool Annotations Interest Group.

**Proposal 2: add a specification requirement that hosts validate user-supplied file content.** Host-side validation requirements are coordinated with the Security Interest Group, and the draft proposal SEP-2356 already references OWASP ASVS V5 for general upload hygiene. If the change is additive, it needs working group consensus first and Core Maintainer approval afterward.

**Proposal 3: make a spec change that breaks existing behavior.** A breaking or fundamental change follows the same sequence of consensus and Core Maintainer approval, with wider review required on top.

**Proposal 4: alter the MCP session model to carry uploads.** This one stops at the scope check. The group excludes changes to the session model, and it excludes changes to the transport layer as well. Consensus among members could not bring the topic in, since expanding the scope requires Core Maintainer approval.

Of the four, only the first can be settled by the working group's consensus alone. The second and third reach the Core Maintainers as spec changes, and the fourth could proceed within this group only after they approve a wider scope.